A Python developer who wants custom tool calls in Claude Managed Agents governed by permission policies, so that some calls wait for a user's approval, needs a recent enough SDK. Releases of the `anthropic` package before 2.19.0 did not have permission policies on custom tools. That version introduced them, and it is also the floor for the reference custom tool loop, the async client pattern that handles approvals.